**Comparison: P/Invoke and C++/CLI for wrapping the Zoom SDK**

Because the native Zoom SDKs are written in C++, a C# or .NET application on Windows cannot use them without a wrapper. The "SDK Wrappers and GUI Integration" guide in the partner-built Zoom plugin (in Anthropic's knowledge-work-plugins repository) weighs two ways of reaching native code from C#, P/Invoke and C++/CLI, and favors C++/CLI. Its assessment covers four aspects:

| Aspect | P/Invoke | C++/CLI |
|---|---|---|
| Complex C++ objects | Difficult | Native support |
| Callbacks and delegates | Manual marshaling | Automatic bridging |
| Object lifetime | Manual GC pinning | Automatic handling |
| `std::function` patterns | Not supported | Works with `std::bind` |

The contents of the wrapper layer match these points. In the guide's architecture, the C++/CLI wrapper `zoom_sdk_dotnet_wrap.dll` holds three things: managed ref classes that use `^` handles, native C++ classes that call the Zoom SDK, and event bridging that runs from `std::bind` to C# delegates. Managed and native code live in the same layer.

The last row of the table shows up directly in the guide's sample. There, the managed class `ZoomSDKManager` has a `BindEvents()` method that attaches a native session-join callback to a method of `NativeEventHandler`, an unmanaged singleton whose instance comes from `GetInst()`:

```cpp
void ZoomSDKManager::BindEvents() {
    ZOOM_SDK::GetSessionService().m_cbonSessionJoin = 
        std::bind(&NativeEventHandler::onSessionJoin, &NativeEventHandler::GetInst());
}
```

The guide lists `std::function` patterns as working with C++/CLI through `std::bind`, and as not supported with P/Invoke.